**Zendesk MCP Bridge Tool Families Compared**

The Claude marketplace listing for the Zendesk MCP Bridge plugin names 24 tools. Every name begins with `C_`, followed by a segment that identifies its family.

| Prefix | Count | Names after the prefix |
|---|---|---|
| `C_tickets_` | 3 | `createTicket`, `getTicketById`, `updateTicket` |
| `C_users_` | 1 | `getUserById` |
| `C_incidents_` | 1 | `list_active_incidents` |
| `C_helpcenter_` | 7 | `createArticle`, `listArticles`, `listCategories`, `listSections`, `showArticle`, `updateArticle`, `updateTranslation` |
| `C_zendesk-public-api_` | 12 | listed below |

The largest family, `C_zendesk-public-api_`, includes four tools for chats and Talk. Two concern chats (`get_chat` and `list_chats`), and two concern Talk (`get_talk_account_overview` and `get_talk_current_queue_activity`).

Its remaining eight tools are all listing tools: `list_groups`, `list_macros`, `list_organizations`, `list_queues`, `list_requests`, `list_satisfaction_ratings`, `list_search_results` and `list_slapolicies`. A full name joins prefix and suffix, as in `C_zendesk-public-api_list_macros`.

The families differ in the verbs that their names use. All twelve `C_zendesk-public-api_` names continue with `get_` or `list_`. The words `create` and `update` appear only in the tickets and help center families: `C_tickets_createTicket`, `C_tickets_updateTicket`, `C_helpcenter_createArticle`, `C_helpcenter_updateArticle` and `C_helpcenter_updateTranslation`.

Naming style differs as well. The tickets, users and help center tools end in camel case, where words are joined with capital letters, as in `getTicketById`. The incidents tool and the public API tools separate words with underscores, as in `C_incidents_list_active_incidents`.